A developer at a drone mapping company wants less configuration in her checker for Anthropic's access records, so she plans to read the log's name from the first signed summary that the server sends and reuse it afterwards.

That defeats the check. In the Access Transparency transparency log (beta, read through the Compliance API by eligible customers), the log's name is its origin, and the signed summary is a checkpoint. Everything the API returns is untrusted, so the verifier builds the origin itself from the organization UUID:

```python
origin = f"axt.anthropic.com/{organization_uuid}"
```

She compares that string byte for byte with the first line of every checkpoint. A checkpoint whose first line differs is rejected immediately, before signatures or anything else are examined. The origin never changes for the life of the organization, so the derived value stays valid from run to run.